**With the Resumable Messages beta turned on, what happens when my Claude stream runs into `max_tokens` or the server timeout?**

On a Messages API request that enables Resumable Messages (beta), a stream that reaches `max_tokens` or the server timeout ends with a stop reason. Look at the `message_delta` event, the stream event that carries the `stop_reason`. If it has a resumption token, you can resume the stream.

Check that the token is present before trying to resume, since resuming is conditional on it. Also be aware that the server timeout doesn't always end with a stop reason: in some cases it ends in a `timeout_error` instead, so your code should handle that outcome too.